After his company's IT team pushed new login settings, Luis, a mobile developer, was told to switch Claude Code to an API key. He originally signed in to Claude Console without one and is tempted to simply log in again on top of the old sign-in.

That order causes trouble. With `forceLoginOrgUUID` deployed, Claude Code refuses the session if an Anthropic profile (what a keyless sign-in stores) and an API key are both on the machine. Luis has to log out first.

For a keyless Claude Code sign-in, he runs this in his shell:

```bash
claude auth logout
```

For a profile created by `ant auth login`, the command is:

```bash
ant auth logout
```

He then logs in to Console again from Claude Code, and that login creates the API key. He needs a role that can create API keys.